**Update Bundle response**

Update Bundle, the Claude API's beta Claude Tag endpoint, returns a `BetaClaudeTagBundle` object with HTTP status 200 when it succeeds. The object describes the Bundle, a named set of access that Claude can use in a Slack channel or workspace. Its `type` is `"bundle"`, and an example with placeholder values looks like this:

```json
{
  "id": "id",
  "created_at": "2019-12-27T18:11:19.117Z",
  "description": "description",
  "display_name": "display_name",
  "instructions": "instructions",
  "type": "bundle",
  "updated_at": "2019-12-27T18:11:19.117Z"
}
```